`headers` is an optional field of a Claude Code HTTP hook, the handler type that posts event JSON to a URL. It holds additional HTTP headers as key-value pairs. A value can reference an environment variable as `$VAR_NAME` or `${VAR_NAME}`. Claude Code resolves a reference only if the variable's name appears in the hook's `allowedEnvVars` list, and it replaces a reference to any unlisted variable with an empty string.

```json
"headers": {
  "Authorization": "Bearer $MY_TOKEN"
},
"allowedEnvVars": ["MY_TOKEN"]
```